**Code review: is clearing the list safe once compaction runs on a thread?**

*A pull request moves our Claude API compaction call into a Python worker. On completion it still empties `history` and inserts the summary. That looks off to me.*

Reject it. Replacing the whole history suits the regular compaction loop, which waits for the response. With background compaction (beta, header `compact-2026-09-04`), the history grows between sending the request and using its result, so emptying the list would discard those newer turns. Record `sent = len(history)` when the request starts, then replace only that many messages, counted from the front:

```python
if summary.stop_reason == "compaction":
    history[:sent] = [{"role": "assistant", "content": summary.content}]
```

Here `summary` is the compaction response. Keep the `stop_reason` check: a response with any other value holds no summary, and the history must remain whole.